Semgrep Assistant gives recommendations on how to review, triage and remediate security findings. Anthropic's "Powered by Claude" directory, a curated list of businesses that use Claude, places it under both Coding tools and Cybersecurity. Semgrep's listing says the Assistant's Autotriage feature reduces backlogs by up to 60% by eliminating false positives, and that it suggests which findings can be deferred or ignored.